Some AWS account links are started from the AWS side and not through the ordinary Verification Portal flow that ties a cloud account to an Anthropic organization. That is the route when the purpose of the link is to obtain one of two things on Amazon Bedrock: zero data retention (ZDR) or Enterprise Frontier Safeguards (EFS). A company that wants ZDR for itself, as opposed to its end customers, learns the first step from its Anthropic account team.